Larger image files fit in one place and larger image counts in another, according to figures from the July 2, 2024 Claude Cookbook guide on retrieval augmented generation. The 10MB-per-image ceiling, paired with a cap of 5 images per turn, belonged to claude.ai. The 20-images-per-request cap, paired with a smaller ceiling of 5MB per image, belonged to the Claude API. These were the limits at the time of that guide's evaluation.